**`name` body parameter (Update a Memory Store, Claude API beta)**

`name` is an optional body parameter, typed as string or null, on the Claude API's beta Update a Memory Store endpoint (`POST /v1/memory_stores/{memory_store_id}`). It sets the new name of the memory store, which is a container for agent memories scoped to a workspace. The value must be 1 to 255 characters long (`minLength: 1`, `maxLength: 255`) and must not include control characters.

```json
{"name": "research-memory"}
```